Comparing request logs, an engineer on a karaoke-playlist service spots a header that nobody on the team wrote: `anthropic-beta: oauth-2025-04-20`. It shows up on calls from their TypeScript backend, which authenticates to the Claude API with a federation token, and he wonders whether some middleware is injecting it.

The SDK is adding it. The Claude API's Python and TypeScript SDKs attach `anthropic-beta: oauth-2025-04-20` automatically when the credential is an OAuth token, such as one from an `ant auth login` sign-in with Anthropic's `ant` command-line tool, or a federation token. Application code in those two SDKs doesn't have to set it. Hand-written HTTP gets no such help. The documented curl call to `/v1/messages` leaves the header out, so adding it manually is something to try when a raw call returns 401.